A manufacturing engineer has an operation list written for revision 1 of a part, while the drawing in front of her is at revision 2. Dropping the revision from the part number would make the two match. According to the data-consolidate skill in Anthropic's Claude for Manufacturing plugin, that match "is exactly the mistake." A routing is the operation list for one revision, and a later revision may have tightened a tolerance that adds an operation. The skill gives this case no automatic fix and reports it as a routing revision mismatch. The report states which revision the routing is for, which revision is being quoted or is current, and what the drawing's revision history says changed, where that history is available.